**The Admin API in CMEK setup on Claude Platform**

The Admin API offers a scripted alternative for the Claude half of customer-managed encryption key (CMEK) setup on Claude Platform. That half consists of adding an Azure Key Vault key to your organization and attaching it to a workspace. The same work can be done by hand in the Claude Console, on the Data retention page. Attaching a key to a workspace can't be undone, and the key can't later be removed or replaced.